**Q: Can the file for `--hold-idle-file` live in a folder owned by the runner's own user? Seems simplest.**

No. A Claude Code self-hosted runner and its sessions share one OS user, so anything the runner's user can write, a session can write too. The hold file, which the host touches to keep an idle session from being released, has to be out of that user's reach.

Create a local directory such as `/var/lib/claude-hold` with mode `755`, owned by a different user such as `root`. Check that the runner's user can't write to the directory or to its parent directories. Then point `--hold-idle-file` at a regular file inside it. The flag requires Claude Code v2.1.311 or later and a non-root runner; self-hosted environments are in public beta on Team and Enterprise plans.